**Web Fetch and private network addresses**

Web Fetch, the built-in URL retrieval tool in Claude Desktop on third-party (3P), refuses some targets in the Claude tab even when `allowedEgressHosts` lists them: private IP addresses, one-word names such as `wiki`, and names ending in `.internal`, `.local`, `.lan`, or `.intranet`. Under the entry for public web pages, `{ "host": "*", "tools": ["WebFetch"] }` (version 20.3155.0 or later), it also refuses a site whose name leads to an address on your private network. Listing that site's host by name opens it.